**Live pages are out of reach during grading**

An agent may search the web and fetch pages while it works, but the evaluation step should not be planned around those same tools. Adding a site to `allowed_domains` or removing it from `blocked_domains` affects the agent's web tools only. In the Claude Managed Agents beta, one participant has neither `web_search` nor `web_fetch` under any of these settings: the grader of an outcome-driven session.